Lucía maintains an internal dashboard at a language school. After a colleague puts a tutoring agent built on Claude Managed Agents out of service, she wants the dashboard to log what came back, and her parser assumes a bare success flag.

That assumption does not match the API. The beta Archive Agent endpoint of the Claude API, `POST /v1/agents/{agent_id}/archive`, returns a `BetaManagedAgentsAgent` object, which represents a Managed Agents `agent`. In the example 200 response the object identifies its kind with `"type": "agent"`. An excerpt of that example:

```json
{
  "id": "agent_011CZkYpogX7uDKUyvBTophP",
  "name": "My First Agent",
  "type": "agent",
  "version": 1
}
```

Lucía changes her parser to read the response as an agent object, and she logs its `id` and `name` for the dashboard.